**Key metrics of the Messages Usage API**

The Messages Usage API, one endpoint of the Usage & Cost Admin API, reports Claude API token consumption through four key metrics:

- `uncached_input_tokens` counts new input tokens, such as prompts and system messages.
- `output_tokens` counts the tokens in Claude's responses.
- `cache_creation` covers tokens cached for reuse.
- `cache_read_input_tokens` counts previously cached tokens that were reused.

The values are aggregated within time buckets, which are fixed intervals of usage.